A student building a plant-care app already sends text questions to Claude on Google Cloud's Vertex AI. Users want to snap a picture of a leaf and ask about it, and she is unsure where the picture belongs in the request.

The picture goes in an image block, placed in the user message alongside text blocks. A block is one typed piece of a message's content. The image block has the type `image` and a `source` giving the encoding (`base64`), the media type (`image/png` for a PNG) and the encoded data. The text block carries the question. In Python, the user message's content looks like this:

```python
import base64

with open("image.png", "rb") as f:
    image_bytes = base64.standard_b64encode(f.read()).decode("utf-8")

content = [
    {
        "type": "image",
        "source": {
            "type": "base64",
            "media_type": "image/png",
            "data": image_bytes,
        }
    },
    {
        "type": "text",
        "text": "What do you see in this image?"
    }
]
```